An associate setting up a tool to track regulators expects to begin by naming agencies, but is first asked what kind of workplace she practices in. This question comes from `/regulatory-legal:cold-start-interview`, the setup skill of the Regulatory Counsel plugin in Anthropic's claude-for-legal repository, and it is asked before the watchlist, the list of regulators the plugin monitors.

She can choose among five practice settings:

- Solo / small firm (no hierarchy)
- Midsize / large firm
- In-house
- Government / legal aid / clinic
- "My practice doesn't fit any of these"

Her answer shapes the gap-response process and the escalation entries. For example, in-house users are asked about routing to the general counsel (GC), solo users have "escalate" mapped to "consult outside counsel," and clinic users route to a supervising attorney. The choice is recorded in the practice profile under `## Who's using this`.